Microsoft Ads Optimizer appears in the Claude marketplace under two categories, Marketing and APIs. Its developer tier is Verified. In the marketplace, verified plugins come from developers whose identity Anthropic has verified, and for this Microsoft Advertising plugin that developer is Automations.app.